# Decision guide: starting, continuing and naming sessions in the Python Agent SDK

In the Python Agent SDK, `query()` begins a new conversation on each call unless `ClaudeAgentOptions` says otherwise. Choose the option by what your application knows about the earlier session.

| Your situation | Option | Default |
| :- | :- | :- |
| You want to pick up the most recent conversation | `continue_conversation=True` | `False` |
| You hold the ID of a particular session | `resume`, set to that session ID | `None` |
| You want to choose the ID yourself rather than take an auto-generated one | `session_id` | `None` |
| You want file changes tracked so they can be rewound | `enable_file_checkpointing=True` | `False` |

**If you set `session_id`,** two rules apply. The value has to be a valid UUID. It also cannot appear together with `continue_conversation` or `resume` unless `fork_session` is set as well.

```python
import uuid
from claude_agent_sdk import ClaudeAgentOptions

sid = str(uuid.uuid4())

first = ClaudeAgentOptions(session_id=sid, enable_file_checkpointing=True)
later = ClaudeAgentOptions(resume=sid, max_budget_usd=1.0)
```

The `later` options pass the ID through `resume` alone and leave `session_id` unset, which stays within the rule.

**If you cap spending on a resumed session,** know what the cap measures. `max_budget_usd` (`float | None`, default `None`) stops the query once the client-side cost estimate reaches the given USD value. Only the call's own spend counts toward it; totals restored from the resumed session are excluded. In the example, whatever the first call cost does not reduce the second call's 1.0. The estimate can also go past the value, so pick a number with headroom below the amount you can actually afford.